**Q: Is there a Claude plugin for managing TikTok advertising? What does it actually cover?**

Yes. TikTok Ads Skills by PaidSync.ai is a plugin listed in the Claude marketplace, and it bundles six skills for TikTok Ads work. They handle an account audit, a search for wasted spend, a check of the pixel and Events API, detection of creative fatigue, a campaign build and a results recap. Between them, the six range from planning a new campaign to reviewing how existing ads perform. The plugin comes from PaidSync.ai, and its marketplace page carries an "Add to Claude" button for adding it.